**Troubleshooting briefing: common Zoom RTMS failures**

Zoom Realtime Media Streams (RTMS) delivers live Zoom media to a backend over a signaling WebSocket and a media WebSocket, after a webhook announces that a stream has started. The `zoom-rtms` skill in the partner-built Zoom Plugin (anthropics/knowledge-work-plugins repository) lists several rules whose violation explains the symptoms below.

**Duplicate connections appear.** Check the timing of the webhook handler. The skill says the handler must respond with 200 before doing any processing. A slow response makes Zoom retry the webhook, and the retry leads to duplicate connections.

**A working connection gets displaced.** Each stream allows only one connection, so a newer connection kicks out the one already in place. Keeping track of active sessions prevents a duplicate attempt to join the same stream.

**The connection closes on its own.** Heartbeats, the keep-alive messages of RTMS, cannot be skipped. When msg_type 12 arrives, the client must send back msg_type 13. This applies on the signaling connection and equally on the media connection, and an unanswered heartbeat results in a closed connection.

**Video arrives but the shared screen does not.** Screen share is a distinct media type, and a video subscription does not include it. Subscribe to it separately, using these values:

| | Video | Screen share |
|---|---|---|
| msg_type | 15 | 16 |
| Media flag | 2 | 4 |

For failing connections, the skill directs readers to `troubleshooting/common-issues.md`. For missing audio or video data, it suggests checking the configuration against `references/media-types.md`.